The **Access from** table on GitLab's page in the Claude Tag admin settings lists the token that was added for the GitLab connector, and its **Used at** entry shows where that token applies. An admin verifies the setup by checking two things: GitLab appears on the **Claude's connectors** tab, and the token is listed in that table. The tab is in **Organization settings > Claude Tag**, under **Claude's access**. The token itself is the GitLab personal access token that Claude uses for API requests.